Because each outgoing reply bears the business owner's name and turns into a commitment the owner is held to, Claude is told to hold all drafted emails until the owner responds to the digest's closing approval question. Writing the drafts needs no such permission, as that step is what saves the owner the hour. This split between automatic drafting and approved sending is an instruction of inbox-manager, a skill in Anthropic's Small Business plugin.